Snowflake was where Cyera's Claude rollout had its broadest effect, according to Anthropic's case study of the cybersecurity company. "Everyone in the company is doing self-service analytics now," said Steve Klementowski, Cyera's VP of AI. Cyera's analytics team, meanwhile, spent less time producing reports and more time improving the data and context that people query against.